**Refused: enabling EFS or disabling Human Review**

You try to enable Enterprise Frontier Safeguards (EFS) on a Claude Platform workspace, or to disable Anthropic Human Review there, and Anthropic rejects the change. One cause for platforms that offer EFS to their customers is a missing prerequisite that the two changes share. Neither goes through while the Compliance API is off, so switch the Compliance API on first.